**Claude Code commands that need feature-flag fetching**

`claude import`, `/import`, `/skill-doctor`, `/big-bets`, `/claude-approvals`, `/eval-builder`, `/access`, `/project`, `/tags`, `/notifications`, and ultrareview can't run when Claude Code skips fetching feature flags from Anthropic. The `/skill-doctor` report in the `/plugin` **Stats** tab won't open, and previews can't be turned on with `showNotificationPreviews`. On Pro, Max, and Ultra plans, `/restart` is unavailable too. `/ship` and `/steward` are also off, except with Claude Code v2.1.331 or later on a third-party provider or in a Claude apps gateway session.